Updating a service credential that Claude uses in Slack, or changing which plugins it loads, means editing the object that holds tool access. The same object carries instructions, GitHub repositories, and allowed or blocked domains. It has a name and can be attached at either of two levels, a whole workspace or one channel. This object is a Claude Tag Bundle, part of Claude Tag (Claude as a Slack teammate), and the Claude Tag API (beta, Claude Enterprise only) both attaches and modifies it.